**My key only has `read:claude_tag`. I figure that's why List Bundles skips the Bundle that Claude Tag made for one of our channels. Which scope should I add?**

The scope isn't the cause: an audit needs only `read:claude_tag`. The Claude Tag API, a beta for Claude Enterprise organizations, doesn't list every Bundle (a named set of access such as connectors and repositories). It leaves out the Bundles that Claude Tag itself manages, and one that Claude Tag creates for a channel is an example of that kind. Reading every page of List Bundles therefore still gives you a partial inventory. After you list the Bundles and their targets, check claude.ai for the access that the lists leave out.